**Q: When exactly does Claude's Code Review start by itself on a GitHub pull request?**

It depends on the setting that an Owner or Claude Ship admin chose for the repository. With **Once after PR creation** or **After every push**, a review starts when you open or reopen the pull request, or mark a draft ready for review.

Pushing a commit starts a review in two cases: the repository is set to **After every push**, or the pull request was subscribed to push-triggered reviews by commenting `@claude review always`. If the pull request still adds and removes the same lines after the push, Code Review can keep the earlier result instead of reviewing again. Automatic reviews skip drafts and pull requests from forks, which need a comment command such as `@claude review`.